**Claude's workspaces: chat, Claude Cowork and Claude Code**

Claude appears in several workspaces, each meant for a different type of work. Chat, Claude Cowork, Claude Code, Claude Design and every other place Claude appears are powered by the same Claude models. Claude Cowork and Claude Code also run on the same engine under the hood, a point that Austin Lau, growth marketing lead at Anthropic, says many people don't know.

Lau's June 2026 framework separates three of these workspaces by purpose. Chat is for answers, brainstorming and thinking out loud. The person brings material to Claude by uploading a file, pasting text or describing a situation, and Claude replies with an answer. Claude Code is made for developers who build and ship software, and Lau tells anyone whose work lives in code to start there. Claude Cowork is where a person delegates work to Claude.

Claude Cowork runs in the Claude desktop app, and it turns the chat pattern around. In Lau's words, "Instead of bringing your work to Claude, you bring Claude to your work." The user points it at a folder on their computer, connects it to apps they already use, and says what they want done. His summary is that "you describe an outcome, step away, and come back to finished work."

The intended audience, according to Lau, is people whose jobs consist of non-technical knowledge work: emails, decks, spreadsheets, docs, meetings and requests to pull together a summary. He says these users don't need to know how to code, and they don't need to know what an "agent" is or how to build one.